**Critical flows in the Zoom Contact Center versioning reference**

The Contact Center versioning reference of the partner-built Zoom plugin, found in Anthropic's knowledge-work-plugins GitHub repository, names the critical flows that should be validated on every release of an integration. They are launch/init, engagement events, channel open/close, and rejoin, with rejoin marked as applying to mobile. This validation is the third item in the reference's version policy, after tracking the SDK version in runtime telemetry and keeping a scheduled upgrade cadence.